The founder of a small invoicing app wants to email users about a release and does not know what to put in or in what order. According to the stakeholder-update skill in Anthropic's product-management plugin, customers want to know what is new, what is coming, how it benefits them and how to get started. The skill's customer/external update template covers this in four parts:

```
What's new:
- [Feature] — [Benefit in customer terms]. [How to use it / link].

Coming soon:
- [Feature] — [Expected timing]. [Why it matters to you].

Known issues:
- [Issue] — [Status]. [Workaround if available].

Feedback:
- [How to share feedback or request features]
```

New features are paired with a benefit and instructions for use, upcoming ones with timing and a reason to care, and known issues with a status and a workaround when one exists.